**Does the Ngrok Agent Skills plugin only help with ngrok login if I'm using the command line?**

No. The `ngrok-setup` skill in the Ngrok Agent Skills plugin for Claude gets you authenticated and ready to use ngrok on whatever surface the task needs. A surface here is the place where you use ngrok, and the listing in the Claude marketplace names three for this skill: the agent CLI, an SDK, or infrastructure-as-code. The skill detects what is already installed and walks you through the authtoken step, which the listing describes as a one-time step.